**Can an agent on self-hosted Claude Managed Agents call an MCP server without any vault credential, just by proving which agent it is? What does the YAML look like?**

Yes. Once the server's `agent_identity` issuer is set up, add an `auth` field to the agent's MCP server entry:

```yaml
mcp_servers:
  - type: url
    name: tickets
    url: https://mcp-gateway.example.com/tickets
    auth:
      type: agent_token
      audience: https://mcp-gateway.example.com
```

The server then signs an agent token, a short-lived JWT that names the agent, and sends it as `Authorization: Bearer <token>` in place of a vault credential. Choose recipients carefully. Anyone who holds the token can act as the agent at that audience until it expires, so send it only to MCP servers whose operator you trust.